A developer writing the continuation loop for a market-research report builder decides to keep going whenever the status is anything other than "unavailable." The loop then breaks on a refused request, where it meets a type that is neither `available` nor `unavailable`.

She is using Resumable Messages, the Claude API beta (header `resumption-2026-10-08`) for pausing and resuming a turn. Once it is enabled, every response carries `stop_details`. A turn can be resumed when `stop_details.resumption` has this shape:

```json
{"type": "available", "token": "..."}
```

Two other types exist today: `unavailable`, and `available_on_other_model`, which appears at a refusal. Since further types can be added, ruling out known negatives is fragile. Her condition should test that the type is exactly `available`, and otherwise look at `stop_reason`.